`jwks_uri` in the discovery document serves the keys that sign Sign in with Claude (beta) ID tokens, and those keys rotate. During manual verification, the fetched set may contain no key matching the token header's `kid` (the key name) and `alg` (the algorithm). In that case, fetch from `jwks_uri` again. If the new set has no match either, reject the ID token.